**Q: I've seen lists of flags for Claude Code's plugin commands, but I can't tell if they're complete or if my version even has them. How do I check?**

Ask the installed binary. Running `claude plugin --help` in your shell lists the plugin subcommands that your version of Claude Code has. For the full set of options of one subcommand, put `--help` after its name:

```bash
claude plugin --help
claude plugin install --help
```

This matters because Claude Code's reference tables cover each subcommand's commonly used options, not all of them, and some flags depend on the version. For example, `--marketplace` on `claude plugin install` needs Claude Code v2.1.292 or later. The `claude plugin <subcommand> --help` output shows every option that your version supports.